Failing loudly instead of running with another account's values is the aim of the Makefile fix recommended in LEARNINGS.md of Anthropic's archived riv2025-long-horizon-coding-agent-demo repository. One way shown is a default that raises an error:

```makefile
AGENT_RUNTIME_ID ?= $(error Set AGENT_RUNTIME_ID in your environment or Makefile.local)
```

An empty string or a sentinel value like `REQUIRED_OVERRIDE` can also replace each account-specific default. To protect `launch`, `update-runtime-env` and `reset`, which it calls sensitive targets, the document also recommends validating required variables first in a new target named `check-config`.